**Q: Honestly, giving sandboxes the whole internet seems easiest. Why wouldn't I do that for all my self-hosted Claude Managed Agents on Kubernetes?**

A prompt injection can make an agent send data to any address that its sandbox pod can reach. Set `egress.mode` in `cma-values.yaml`, the sandboxes chart's values file, to the narrowest mode in which your agents' commands still work:

* **`closed`** fits commands that need no network. Expect `pip install` and `curl` to a website to fail.
* **`gateway`** fits commands that need only certain hosts, which you list.
* **`publicInternet`** fits commands that need the whole internet, and only for agents that handle neither sensitive data nor untrusted content.

In `publicInternet` mode, sandbox code can send any data that it can read to the public internet.